Some ways of spending less on the Claude API leave answers exactly as good as before, while others make the model less capable. That difference fixes the sequence of work. Changes with no quality penalty, such as caching the prompt or sending non-urgent traffic through batch processing, are handled at the start and are called free wins. Changes that buy savings with accuracy, such as reducing effort or picking a different model, are held for the end and are called tradeoff levers.